**Where a Claude plugin's agents run**

When you want Claude to delegate parts of a task to the agents packaged in a plugin, work in Cowork or Claude Code, since those are the apps that run plugin agents. Chat supports three other parts of a plugin: its skills (written instructions for a task), its commands (run by name), and its connectors (access to an external service).